# When changing only the model ID isn't enough: requests that never mentioned thinking

A simple Claude Opus 4.8 integration often has no `thinking` field at all. On that model the omission means thinking is off, since it runs only on request. Claude Fable 5.2 reads the same omission differently and applies adaptive thinking, where the model decides when and how much to reason. Three parts of a Messages API client feel the difference.

**The output allowance.** On Claude Fable 5.2, `max_tokens` is shared between thinking and response text, and thinking tokens are billed as output tokens. A limit sized for a bare answer needs revisiting. Where less thinking is wanted, the lever is a lower `effort`.

**The parser.** A response can open with `thinking` blocks, so the first block isn't necessarily the answer. In Python:

```python
# Assumes the first block is text
reply = response.content[0].text

# Selects by type
texts = [block.text for block in response.content if block.type == "text"]
```

The `thinking` field itself is display text and shouldn't be parsed as anything else. Setting `thinking.display` to `"summarized"` makes Claude Fable 5.2 return readable summaries.

**The effort value.** Lowering effort shouldn't be guesswork, and a level tuned on Claude Opus 4.8 isn't to be carried over. Run a new effort sweep, trying the levels against your own evals on Claude Fable 5.2, and choose from those results.

These three checks are only part of the move. The migration from Claude Opus 4.8 also includes Anthropic's checklist for Claude Opus 5, followed with `claude-opus-4-8` as the ID that `claude-fable-5-2` replaces.